**Adding a watcher to a Claude for Legal plugin**

A legal team that needs a recurring watcher of its own can write one as a markdown file with a cron-style schedule, which is the form taken by the scheduled agents in Anthropic's Claude for Legal plugins. Those agents sit under `<plugin>/agents/`. Nothing has to be built afterwards: the `anthropics/claude-for-legal` repository consists of markdown and JSON and involves no build step.